Three questions can be asked about a single collaboration between a person and an AI: what are we creating, how are we approaching it, and how are we interacting? Claude Academy's Teaching AI Fluency course attaches a name to each within its Description-Discernment loop. The first question is the Product lens, the second is the Process lens, and the third is the Performance lens. They are different views of one shared process.